When a playground (a single interactive HTML file made by the playground plugin for Claude Code) needs to let someone review a git commit, a pull request or another code change and leave feedback on individual lines, there is a template written for that job. It is called the diff review template, and in the GitHub repository anthropics/claude-plugins-official it sits at `plugins/playground/skills/playground/templates/diff-review.md`.